A market-research startup has three traffic sources: live survey analysis against `api.anthropic.com`, engineers coding in Claude Code with an API key, and an overnight bulk job that works from uploaded files. A developer is mapping which of them leave a trace when Anthropic staff view content.

The relevant feature is Access Transparency, available to eligible customers. A surface is covered when human access to its content generates `anthropic_access` events on the Compliance API Activity Feed. The Claude API is covered for prompts, completions and data directly embedded in API inputs, limited to the APIs and features that zero data retention (ZDR) covers. Claude Code with an API key is covered as Claude API traffic. The Message Batches API and the Files API are not covered, as with ZDR, so the overnight job falls outside the record wherever it uses them.